# Worked example: testing a Docker Compose MCP tunnel with a tool call

Priya runs an MCP tunnel for Claude Enterprise on one Docker Compose host, at release 3.0.0 or later (the minimum for this procedure if the tunnel is a research preview tunnel). Her tunnel client's log already has `relay authenticated` lines. She knows those lines leave two questions open: whether the connection is current, and whether the domain and certificate are right. Her MCP server now has a connector, so she tests with a tool call.

She asks Tomás, a member of the organization, to help. He opens his connector settings in claude.ai, finds the connector, and clicks **Connect** to sign in. Then he asks Claude to use one of the connector's tools.

Priya has 2 minutes from the call to read the log of `mcp-proxy`, the proxy that routes requests to her server. She changes to the install's deployment directory, where Docker Compose commands run, and enters:

```bash
docker compose logs --since 2m mcp-proxy | grep "request completed"
```

Among the results, she looks for lines whose `request_host` field holds the connector's hostname. The `status` field on each line is her MCP server's response.

She finds two. The earlier one has status `401` and dates from before Tomás signed in, which is normal. The later one has status `200` and matches the time of the tool call, so the tunnel works. A `202` at that moment would have meant the same thing.

Had the call produced no line, or some other status, her next task would have been to find where the request failed.